**How to convert rows with `/review-commerce-agent`**

The commerce-builder plugin for Claude Code, in the GitHub repository anthropics/commerce-agents, includes a command that reviews a shopping or merchant agent you already run or are building. Install the plugin first:

```bash
claude plugin marketplace add anthropics/commerce-agents     # or the path of a local clone
claude plugin install commerce-builder@claude-commerce-agents
```

Steps 1 to 3 of `/review-commerce-agent` map your agent, write a decision record and produce a conversion table, which compares the agent with the reference implementation one row at a time. A review alone ends there. Step 4, "Convert a row", changes the agent, and it works on the rows you picked.

1. **Pick the rows.** The command presents the table, stops, and asks which rows to convert.
2. **Wrap the service calls.** Before the first code row, the calls your agent already makes to its services become a subclass of `StorefrontBackend` or `MerchantBackend`. The stated reason is that the rows can then land one at a time.
3. **Bring in the row's module.** For a Python agent, the module is imported from the reference package and your own version is retired. For an agent in another language, the module is ported under the same name, following what `/scaffold-commerce-agent` lays out.
4. **Check the result.** The eval suite runs, and turn two of a conversation shows cache reads. The plugin's commerce-prompt-caching skill says where to look for them.
5. **Update the record.** The decision record is the `## Commerce agent decision record` part of the project's `CLAUDE.md`, and it is brought up to date.

The last two items repeat after every converted row.